A systems administrator at a software company wants the sales team to try the combined chat-and-project assistant before everyone else does. He also wonders what happens on his account, which already uses zero data retention for Claude Code.

The unified Claude experience, Claude chat and Claude Cowork as one product, became generally available for Claude Enterprise on October 23, 2026. Claude Enterprise admins control access to it by role and manage the rollout in Organization settings, which is where a staged start would be handled. His second question changes the picture, though: Anthropic's announcement says organizations that use zero data retention for Claude Code stay on their current configuration. Anthropic's admin setup guide has the details, and existing Claude Enterprise customers were told they would receive an email about their organization's rollout.